The invoicing service that a landscaping firm's agent talks to has a settings page with a button for a token that never expires. Next to it is a longer OAuth setup. The developer, short on time, leans toward the button.

For a vault credential managed with the Anthropic Terraform provider (beta), the recommendation goes the other way. Where a service supports OAuth, prefer an `mcp_oauth` credential with a refresh token over a long-lived static token. This invoicing service does support OAuth, so the `anthropic_beta_vault_credential` should be an `mcp_oauth` one.

Two rules hold for either kind. The credential's `mcp_server_url` has to be the same URL as the agent's `mcp_servers` entry, since the API matches on URL alone. The secret arguments are write-only, so the variables that supply them should carry `ephemeral = true`.